Why does a script that caps spending for staff at one car dealership see nobody at the sister dealership? Both run Claude Enterprise as linked organizations under the same parent organization, and the developer assumed that one credential would serve both.

The script's Enterprise Admin API key holds `read:spend_limits` and `write:spend_limits`. Like most scopes, these act only on the organization in which the key was created, so the second dealership needs a key created in its own organization.

Only three kinds of scope can reach beyond that boundary:

* Compliance API scopes, which reach all linked organizations on a new key only if it is created at admin.claude.com
* Group scopes, `read:rbac_groups` and `write:rbac_groups`, which act on groups that linked organizations share
* The audit scope, `read:org_audit`, although a new key with it reaches only the organization it is created in